**Where to find a recommended call order for Zoom Electron apps**

Developers who need to know in what order an Electron app should initialize, authenticate, join and leave a Zoom meeting can follow a recommended seven-step runtime sequence. That sequence, written for Electron Meeting SDK integrations, appears on the "Lifecycle Workflow" page of the Meeting SDK skill in Zoom's partner-built plugin for Claude. Anthropic's GitHub repository anthropics/knowledge-work-plugins holds the plugin under `partner-built/zoom-plugin`.